Some developers want Claude to run code but do not want to execute anything in their own application. A user-defined tool is the wrong fit for that goal, since the developer's code must perform each call. The Claude API offers server-side tools for this case, hosted on Anthropic's infrastructure and enabled simply by adding a definition to the request. The one that gives Claude a secure sandbox container for running code is the code execution tool.